`vouch-init` is the component of the Vouch plugin, listed in the Claude plugin marketplace, that scaffolds a new vouch pipeline project. It works interview-style. According to the listing, it produces a `pipeline.md` that describes the stages and an initial state file, along with two optional files: a `budget.json` wallet and a `checklist.md` witness template.